Three regional offices of a furniture maker will share one delivery-quote agent, each on a different platform: Claude Models on Google Cloud (Google managed), Microsoft Foundry (hosted on Anthropic) and Microsoft Foundry (hosted on Azure). The agent measures a route, reconsiders and then prices it, and the lead developer wants one model for all offices.

Reconsidering between tool calls is interleaved thinking, which the Messages API turns on by default as part of adaptive thinking. Seven models have it with Available status through the Messages API on all three platforms:

* Claude Opus 5.5, Claude Opus 5 and Claude Opus 4.8
* Claude Sonnet 5.6, Claude Sonnet 5.5 and Claude Sonnet 5
* Claude Haiku 5.5

Any of the seven lets the offices standardize, and none of them is listed as needing the beta header `interleaved-thinking-2025-05-14`.